Platform access to Enterprise Frontier Safeguards (EFS, beta) on Claude models on Google Cloud (Google managed) is obtained once, not per end customer, and in this order:

1. Link each Google Cloud project you'll use. If the buckets or encryption key sit in a different project from the one calling Claude, link that project too.
2. Ask your Anthropic account team to approve the organization as an EFS platform.
3. Accept the EFS terms for customer use when the team asks.
4. Receive the Terraform module for your buckets, which is sent after approval.